**Q: What exactly counts as an infrastructure failure when I'm triaging a Claude app's eval results? Just the crashes?**

A: Crashes are one of two forms. In `/claude-api hillclimb`, the harness/infra bucket first holds cases that errored before the model produced any scorable output: an auth failure, a timeout, a rate limit, or a broken environment setup. The second form is easier to miss. Some harnesses, meaning the code that runs and records the cases, score the failure instead of raising an error, so it appears as an ordinary zero. You find those by reading the transcript for infra markers: retries exhausted, stall ceilings, or empty outputs. Zero-scored cases with those markers go in the same bucket as the errored ones.